Modifying data retention settings in a Claude Enterprise organization can delete data right away. As soon as a Primary Owner or Owner saves the change, any chat or project data that falls outside the new retention period is deleted immediately. Data past its retention period is permanently deleted and cannot be recovered, so the new period should be checked before saving.